A sales representative needs a branded one-pager for tomorrow's meeting, but the design queue is a week long. At many companies he would wait or improvise; AirOps, a startup that helps marketing teams win visibility in AI search, set things up differently for its own staff.

AirOps built an org-wide skill covering its full visual and web design system. Skills are folders of instructions, scripts and resources that Claude can use to specialize in a task. With this one, any AirOps team member can generate on-brand assets, slide decks and one-pagers without filing a design ticket. A second piece supplies context: the AirOps MCP connector gives every employee direct access to brand voice and visual guidelines, product knowledge and knowledge base content while they create. According to Anthropic's case study, infrastructure that would have taken months to build manually was embedded in daily workflows within a single quarter.